**Q: We want Claude Code cloud sessions on our own servers, but I can't find the option anywhere. Is it on by default?**

No, it has to be switched on. Claude Code self-hosted environments, which run cloud sessions on infrastructure you operate, are in public beta on Team and Enterprise plans. Someone with the Owner role in your organization enables them by opening the **Cloud environments** admin page at claude.ai/admin-settings/cloud-environments and turning on **Allow self-hosted environments**. If you aren't an Owner, ask one to change that setting. Check your plan first, because the beta covers Team and Enterprise.